**Q: What does an icon entry look like in SEP-973, and do I have to host the image somewhere?**

Hosting is one of two options. In the Model Context Protocol (MCP) proposal SEP-973 (created 2025-07-15), an icon can be either an icon URL or a base64-encoded data URI, which carries the image data inline. The TypeScript interface is:

```typescript
export interface Icon {
  src: string;
  mimeType?: string;
  sizes?: string;
}
```

Only `src` is required, and it is a standard URI pointing to an icon resource. `mimeType` and `sizes` are optional. Consumers MUST take steps to ensure that icon URLs come from the same domain as the client/server or a trusted domain, so pick the host with that in mind. This shape reflects the accepted design, and the current MCP specification is authoritative.